About 15 minutes is the setup time that Claude quotes to a new user in an example first session for Anthropic's Small Business plugin. The stated end point is that Claude knows enough about the business to be useful right away. An owner begins this session by saying "get me started", which is the trigger phrase for the plugin's onboarding skill, smb-onboard.